Blank Metal, an AI-native engineering firm of 30 people, has trained more than 700 people in Claude Code and Claude Cowork. Asked by Anthropic how the firm scaled this, Chief Revenue Officer Elli Rader said, "We're up to about 710 as of June 1." She also noted that a good amount of the team has a background in edtech (education technology) and that the firm's lead AI engineers used to be teachers.